A design system in Claude is itself an artifact. It is a page that can be opened, edited and shared, and it is listed on the Artifacts page together with the rest of the person's work. The page holds the company's design decisions that Claude uses for decks, designs and prototypes. Design systems are in beta on Pro, Max, Ultra, Team and Enterprise plans and aren't offered on Free.